A designer wants a shop's chat assistant to show visual elements instead of plain text alone. She asks how those elements get from the model to the customer's screen.

In the design of Anthropic's commerce-agents repository, UI consists of presentation tool calls, meaning that an interface element is expressed as a call to a tool. Its `CLAUDE.md` states the rule this way: "UI is presentation tool calls, validated and filled in on the server, streamed as `ui` events."

The rule names three steps. First, the element begins as a presentation tool call. Second, the server validates that call and fills it in. Third, the result is streamed as a `ui` event. For the designer, this means that validation and filling in are server work, and that what comes down the stream for her interface is `ui` events.